**Does Claude Cowork have its own memory, or does it share one with regular Claude chat?**

It shares one. On August 25, 2026, Anthropic announced that, starting that day, the memory Claude uses in chat is the same memory it uses in Claude Cowork. Cowork gained memory with that announcement, and the memory it gained was the existing chat memory, not a second store. The effect Anthropic described is that Claude begins from what it already knows about you, whether you are talking with it in chat or handing a task to Cowork. You do not have two sets of remembered details to build up and maintain.